**How to handle a bash tool call in Python**

Once the Claude API bash tool (`bash_20250124`) is declared, each `tool_use` block for it has an `input` of either `{"restart": true}` or `{"command": "<string>"}`. Handle it in four steps.

1. Test for `restart` before anything else. Reset the session and reply with a confirmation string.
2. Screen the command, which is untrusted model output. Refuse shell operators (`&&`, `|`, `;`, `` ` ``, `$()`) and permit only executables on an allowlist. A blocklist is not sufficient.
3. Log the command, run it under a timeout, and return stdout and stderr combined.
4. Report failures in a `tool_result` with `"is_error": true` so that Claude can recover.

```python
import logging, shlex, subprocess

ALLOWED = {"ls", "wc", "grep"}
OPERATORS = ("&&", "|", ";", "`", "$(")

def handle_bash(tool_use_id, tool_input, reset_session):
    def result(text, failed=False):
        block = {"type": "tool_result", "tool_use_id": tool_use_id, "content": text}
        if failed:
            block["is_error"] = True
        return block

    if tool_input.get("restart"):
        reset_session()
        return result("Session restarted.")
    command = tool_input["command"]
    logging.info("bash: %s", command)
    try:
        argv = shlex.split(command)
        if any(op in command for op in OPERATORS) or not argv or argv[0] not in ALLOWED:
            return result("Command not permitted.", failed=True)
        done = subprocess.run(argv, capture_output=True, text=True, timeout=20)
    except (ValueError, OSError, subprocess.TimeoutExpired) as err:
        return result(str(err), failed=True)
    return result(done.stdout + done.stderr)
```

This function screens commands but isolates nothing. It has to run inside a container, in a VM or as a restricted user, with resource limits applied there. Anthropic hosts no sandbox for client-side tools, so providing that environment falls to you.